An equipment coordinator wants to know which machine produced each result, who ran it and when. He has a flat table made from nested instrument data and needs to find the matching columns.

The flattening guide of the instrument-data-to-allotrope skill, in the Bio-Research plugin of Anthropic's knowledge-work-plugins repository, maps fields of ASM (hierarchical JSON) to CSV columns:

```
device-system-document.
  device-identifier              → instrument_serial_number
  model-number                   → instrument_model

measurement-aggregate-document.
  analyst                        → analyst
  measurement-time               → measurement_datetime
```

The machine's identifier is in `instrument_serial_number` and its model in `instrument_model`, both drawn from the `device-system-document`. From the `measurement-aggregate-document`, `analyst` keeps its name and `measurement-time` is renamed `measurement_datetime`. Because the guide repeats metadata on every measurement row, the coordinator can read these values from any line. In the guide's cell-counting example they are `VCB001`, `Vi-CELL BLU`, `jsmith` and `2024-01-15T10:30:00Z`.